**We have years of Cursor and Copilot rules. Does moving to Claude Code mean retyping them all into CLAUDE.md?**

Run `/init` first. This Claude Code command generates a `CLAUDE.md`, and while doing so it reads other tools' instruction files and incorporates the relevant parts. It picks up Cursor rules in `.cursor/rules/` or `.cursorrules`, and Copilot rules in `.github/copilot-instructions.md`.

More formats are covered when the environment variable `CLAUDE_CODE_NEW_INIT=1` is set. In that case `/init` also reads `AGENTS.md`, `.devin/rules/`, `.windsurf/rules/` or `.windsurfrules`, and `.clinerules`. Your Cursor and Copilot files don't require the variable, so set it only if you want those additional files included.